**Q: So the cure for broken preserved thinking on Claude is deleting every code path that touches old turns, right?**

Only for the accidental ones. An edit to earlier history invalidates the thinking blocks after it, but the fix depends on why the edit exists. Accidents, such as a timestamp in the system prompt that nobody needed or a plugin that lands inline on request 2, are simply removed. Deliberate edits serve the product: a compaction it relies on, or a user-invoked reset that starts a new conversation. Replace those with their append-only form, which leaves what was already sent unchanged. Where no append-only form exists yet, measure the edit's effect and then decide what to do with it.